A university network engineer is moving campus services to IPv6. Staff there use Claude Desktop, and she wants the virtual machine that serves as its workspace to have IPv6 too. She searches for a setting she can push to every managed computer at once.

The key she needs is `coworkVmIpv6Enabled`, a boolean that Claude Desktop v1.52386.0 (2026-09-10) added to managed configuration. It enables IPv6 in the workspace VM. On computers under device management (MDM), she deploys it by that name through a plist or the registry.

Departments without MDM use JSON, either in a local configuration file or through bootstrap remote configuration. There the name is shorter, `workspace.vmIpv6Enabled`:

```json
{
  "workspace": {
    "vmIpv6Enabled": true
  }
}
```

The key first shipped in v1.52386.0, so she checks that devices run that release or later.